**Banning one unreliable site from a study helper**

Learners using an amateur-radio exam app paste links and ask Claude to explain them. One forum keeps supplying wrong answers, and the developer wants everything readable except that site.

The web fetch tool on Claude Platform, which lets Claude retrieve webpages and PDFs, has two domain filters. `blocked_domains` lists sites it never fetches from, and `allowed_domains` restricts it to the listed sites only. A tool definition cannot combine the two, so the developer picks the blocklist:

```json
{
  "type": "web_fetch_20250910",
  "name": "web_fetch",
  "blocked_domains": ["forum.example.com"]
}
```

That object goes in the `tools` array of a Messages API request. A URL stopped by the filter produces the `url_not_allowed` error code. If the app later moves to Claude Managed Agents, the same fields are set on the `web_fetch` entry of the agent toolset.